One form of the list-channels request in the Claude Tag API (beta, Claude Enterprise organizations only) disregards the pagination cursor and any valid page limit, and answers without a cursor of its own. It behaves this way because it looks up a single channel instead of paging. The trigger is adding `slack_channel_id` to the request, spelled `slackChannelId` in Java, `slackChannelID` in PHP, and `SlackChannelID` in C# and Go.